Tired of rewriting the same filtering and training code for every project, a bioinformatics contractor looks for ready-made pieces he can combine. The scvi-tools skill of Anthropic's Bio-Research plugin ships seven modular command-line pipeline scripts in `scripts/`, meant to be chained together or modified as needed.

`validate_adata.py` checks data compatibility. `prepare_data.py` does quality control, filtering and selection of highly variable genes (HVGs). `train_model.py` trains any scvi-tools model. `cluster_embed.py` computes neighbors, UMAP and Leiden clustering. `differential_expression.py` runs differential expression analysis. `transfer_labels.py` transfers labels with the scANVI model, and `integrate_datasets.py` integrates multiple datasets.

Chaining works by passing one script's output file to the next, as when `prepared.h5ad` links these two commands:

```bash
python scripts/prepare_data.py raw.h5ad prepared.h5ad --batch-key batch
python scripts/train_model.py prepared.h5ad results/ --model scvi
```